**`⏸ Pending approval` in untrusted workspaces**

A repository could commit a `.claude/settings.json` that self-approved the MCP (Model Context Protocol) servers in its `.mcp.json`. Claude Code 2.1.196, released June 29, 2026, made a security change so that such servers were no longer spawned by two commands, and untrusted workspaces displayed `⏸ Pending approval`. The commands were `claude mcp list` and `claude mcp get`.